Allowing or blocking plugin marketplaces is a control admins have over Claude Code. For Claude API and third-party API plans, admins apply it by pushing managed settings to users' machines, while for Team and Enterprise plans the admin console is where an owner makes the choice. The same plugin controls cover mods, Anthropic's small TypeScript functions for customizing Claude Code, because plugins are the package in which mods are delivered.